On March 1, the only developer at an antiquarian bookshop submits 12,000 catalog entries for Claude to summarize, then leaves for a month. The run finishes on March 2. She plans to collect the summaries on March 31, reckoning 29 days from the finish.

Her count begins on the wrong day. The Message Batches API, which processes Messages requests asynchronously, stores both the submitted requests and the generated responses for at most 29 days after batch creation. The timestamp that matters is `created_at`, and the processing time `ended_at` does not restart the clock. For a batch created on March 1, the 29 days run out on March 30, and after that the results can no longer be downloaded.

A scheduled script solves it: poll the batch's status, then retrieve and save the results once processing has ended. She should also keep her own copy of the prompts.